**Is a lone `system.message` enough to launch each scheduled run?**

*I saw that Claude Managed Agents deployments accept `system.message` in `initial_events`, so I planned to put all my instructions there and nothing else.*

On its own, it isn't. A Managed Agents deployment (beta, `managed-agents-2026-04-01`) needs at least one starting event in `initial_events`, and only two types qualify: `user.message` or `user.define_outcome`. An empty list doesn't meet that requirement either. The field does accept `system.message`, but you still have to include one of the two starting types. The simplest is a text message:

```json
"initial_events": [
  {"type": "user.message", "content": [{"type": "text", "text": "Run the weekly compliance scan."}]}
]
```